**Why Claude Code contacts IAM Identity Center only occasionally**

Someone using an SSO-backed profile with Claude Code on Amazon Bedrock will see roughly one credential request to IAM Identity Center for each credential lifetime, not one per API call. Claude Code keeps using what it already resolved, stopping five minutes ahead of the expiry time, or after an hour if the credentials carry no expiration at all. This behavior comes from its in-memory credential cache, which is filled by a single resolve of the AWS default credential provider chain.